Reviewing a support tool for a large enterprise, a procurement analyst adds a question to her checklist: what happens to customer conversations if the AI model underneath stops responding? For Assembled Assist, the AI agent and copilot from Assembled that relies on Claude, Anthropic's case study lists two relevant design points. Assist has a multi-model architecture that enables seamless failover during outages; failover means moving work to an alternative when one part fails. It also has a secure failover architecture for enterprise reliability. The case study describes an incident in which switching mattered: during a critical competitor outage, Assembled switched to Claude in 20 minutes to maintain service for its enterprise customers.